**Is a two-line system prompt worth caching?**

*Beginner here. I added `cache_control` to a tiny Claude prompt. What sort of content is this feature meant for?*

Size matters as well as stability. Claude prompt caching requires the cached portion to reach a minimum number of tokens, and that minimum depends on your model and platform. A two-line prompt may fall short, so check the threshold for the combination you use.

The feature is meant for content that stays the same and gets reused across requests:

- system instructions
- background information
- large contexts
- tool definitions that you send frequently

A long set of operating instructions plus reference material that accompanies every call fits well. Timestamps and per-request details do not, since a cache hit needs an identical prompt segment.